When Anthropic writes workspace data to a bucket in your cloud account, the related charges appear on the cloud provider's bill. They cover the storage itself, reads, writes, operations on the encryption key, and network transfer where it applies. Anthropic adds no fee of its own for the feature behind these charges, which is customer-owned storage in Enterprise Frontier Safeguards (EFS, in beta).